Claude Code's Default option doesn't always land on the model that a Claude Enterprise admin picked. If that model is restricted or unavailable for the account, Claude Code skips it and can turn to another role default or the organization-wide one, falling back to its ordinary resolution otherwise. If the model is missing from `availableModels` while `enforceAvailableModels` is set and prefix matching is at its default, a usable model from the list replaces it, provided one exists. These are restriction checks on the organization default model.